Both infrastructure deployments for a researcher's coding agent finished cleanly, and she is ready to build the container image. A colleague asks whether the agent's role has all of its permissions yet.

According to the new-fork checklist in LEARNINGS.md, from Anthropic's archived riv2025-long-horizon-coding-agent-demo, work remains after the second `make deploy-infra` pass. She adds three inline policies to the AgentCore execution role: one for ECR permissions, one for Bedrock inference profile permissions and one for CloudWatch Logs permissions. She then adds SSM permissions if they are not already present.

The notes explain two of these gaps. The CDK stack, the project's infrastructure code, does not grant ECR read access, so each new deployment needs it added by hand. The stack's Bedrock policy uses `anthropic.*`, which does not match cross-region inference profiles named `us.anthropic.*`. Building and pushing the Docker image comes next in the checklist.